**We're reorganizing cloud accounts soon. Could we swap the EFS bucket later, or disconnect it and keep EFS running without one?**

Swapping is possible, but disconnecting has a price. Customer-owned storage, meaning your own bucket connected to Enterprise Frontier Safeguards (EFS, in beta on Claude Platform), is partly reversible. You can change the bucket. You can also stop using it, but stopping takes the workspace off EFS.

One effect may outlast the bucket: using customer-owned storage can permanently turn on Access Transparency, which records Anthropic personnel access to the data it covers. As you redraw your accounts, plan to use the bucket with one Anthropic organization only rather than sharing it between several.